**Skipping the rediscovery phase**

Starting cold would force a coding agent to explore the code base once more and work back through choices that were already settled. Two habits remove that cost. The closing move of each session is to note finished work and outstanding work in a progress log, and the opening move of the next is to read the saved files, which restores the project's state. Those habits turn Claude's memory tool into a recovery mechanism and form the core loop of its multisession software development pattern.